Long subtitle-timing jobs are running around the clock at a film-localization studio, on workers that its developers operate themselves. Their hand-made credential is nearly a year old, and nobody wants a job dropped halfway through a reel.

Those workers poll a self-hosted Claude Managed Agents server on Kubernetes with an environment key that the team created. The Helm charts don't renew such a key, so it is replaced with the `cma-server-admin` CLI from the top of the release archive, in this order:

1. Run `mint-key` to create a new key for the same environment.
2. Set the new key as `ANTHROPIC_ENVIRONMENT_KEY` on every process that polls, and restart each process.
3. Run `revoke-key` on the old key once no worker uses it.

Revocation comes last for a reason. A worker that still uses a revoked key gets a `401` error and gives up the session it was serving.